A logistics company runs its Claude-powered document summarizer through Bedrock. A developer preparing a budget for an eval hill-climb, a series of rounds that change the app and rerun a fixed eval, has multiplied her token totals by the first-party Claude API prices and charged every input token at the same rate.

Both choices distort the estimate. The per-token prices have to be those of the provider that actually serves Claude. First-party prices shouldn't be assumed for Bedrock, Vertex or other providers, so she looks up or asks for the Bedrock rates. Cached reads, input tokens served from the cache, are priced well below base input tokens, and their price differs by model. She separates cached reads from base input in her `usage` totals and applies the matching rate for her model to each.